**A project map that duplicates the project**

When Farid joined a hospital-scheduling startup, he spent an afternoon writing a folder-by-folder tour of the codebase so that Claude Code would know its way around. Two refactors later, half of the tour describes directories that have moved.

The tour lives in `CLAUDE.md`, the file of project instructions that Claude reads in Claude Code. Describing architecture and file layout there was once good advice, but it is no longer needed, because Claude reads the repo itself. `CLAUDE.md` should contain only what isn't in the repo.

Farid deletes the tour and writes down knowledge that Claude can't see from the code alone. In his case that is the deploy process, which until now lived only in a senior engineer's head.